Strict tool use (`strict: true` on a Claude API tool) compiles each tool's schema, and the API caches the compiled result separately from message content. Those cached schemas do not receive the same protections for protected health information (PHI) that prompts and responses receive. This difference is the reason PHI must stay out of strict tool schema definitions, even though the feature is HIPAA eligible.